**Rising output tokens as the price of avoiding 400 errors**

A production service on Claude Fable 5.2 can stop failing on edited conversation history by having the API discard invalidated thinking blocks, but output tokens can go up as a result. That makes the option a temporary measure until the edits are fixed, tracked through `input_transformations` entries. A service left on the default watches its 400 errors instead. The two modes are `"drop_block"`, which requires the `thinking-binding-controls-2026-08-01` beta header, and the default `"error"`, both values of `prefix_mismatch_behavior`.